**Finding which call ran when in an MCP Inspector load test**

To tell which call a record describes, who made it and when it began, read three fields of the per-call file from the MCP Inspector CLI's `--load --output <path>`. The call's number across the whole run is `seq`. The worker responsible is `worker`. The offset from the beginning of the run, or from the beginning of the stage when the load is stepped, is `startMs`.

```json
{"seq":17,"worker":3,"startMs":412.5,"latencyMs":14.218,"outcome":"ok"}
```

Lines from a stepped run also carry `stage`, and lines from a weighted scenario run also carry `step`.